Whether the task was completed, what the business said, and a transcript: these three items make up the structured result that a user receives from a call made through one Claude marketplace plugin. The calls behind that result are real outbound phone calls, placed to US businesses on behalf of the user. The plugin that places them and returns the result is PlaceCall.